**Paths from a Claude Design concept to a working app**

Turning a design into a running product is the shared theme of four partner statements about Claude Design. For backend infrastructure, the route is a connection to Wix Headless, as Wix described it. For shipping an interface, Vercel said that designers and developers can push it directly to Vercel. Production-ready applications are what Lovable said designs can become on its platform. Building, refining, and shipping an on-brand app after designing it is what Replit attributed to its Claude Design MCP integration.